**Auto-approval or confirmation of tool calls**

Whether a tool call goes through automatically or waits for confirmation can be decided tool by tool for a Managed Agents agent on Amazon Bedrock. For web search, the choices are named `always_allow`, `always_ask` and `auto`, each written as an empty object because it has no attributes of its own. The Anthropic Terraform provider's `anthropic_beta_bedrock_agent` resource calls this setting `permission_policy`, and both the `web_search` config and the `write` config accept it.

```terraform
web_search = {
  permission_policy = { auto = {} }
}
```